**Worked example: diagnosing missing consent in a Claude Office add-in rollout**

Suppose an administrator has deployed the Claude Office add-in using the claude-for-msft-365-install plugin, with `entra_sso=1` in the manifest (the add-in's configuration XML), and has also deployed the Outlook manifest. Two symptoms appear.

**Symptom one: NAA sign-in inside the add-in fails for every user in the tenant.** This is what happens until a Global Admin grants the once-per-tenant Entra SSO consent. The administrator checks whether the add-in's service principal exists in the tenant:

```bash
az ad sp show --id c2995f31-11e7-4882-b7a7-ef9def0a0266 --query appId -o tsv
```

The command errors with "does not exist", so consent didn't complete. The administrator runs `/claude-for-msft-365-install:consent`, which tells Claude to print the Entra SSO consent URL and have it opened in a browser where a Global Admin for the tenant is signed in. A permissions screen shows that the add-in reads the user profile and extension attributes. The Global Admin clicks Accept and reaches a page reading "Admin consent granted, you can close this tab." Run again, the check returns `c2995f31-11e7-4882-b7a7-ef9def0a0266`, the same GUID, which shows that the service principal exists and consent worked.

**Symptom two: users see "Need admin approval" the first time Claude tries to read mail.** This wall appears for every user when Microsoft Graph consent for Claude for Outlook is missing. That consent is separate from the `entra_sso` one, applies only when the Outlook manifest is deployed, and would be required even with `entra_sso` off. A Global Admin therefore opens the Graph consent URL as well and clicks Accept.